**A resource notification arrives at my MCP client. How do I tell which subscription it belongs to and which resource changed?**

Look in `params`. In the Model Context Protocol (MCP) specification version 2026-07-28, both `notifications/resources/list_changed` and `notifications/resources/updated` carry the key `io.modelcontextprotocol/subscriptionId` inside `params._meta`, which correlates the message with a subscription opened through `subscriptions/listen`. The updated notification adds a `uri` parameter that names the resource that changed:

```json
{
  "jsonrpc": "2.0",
  "method": "notifications/resources/updated",
  "params": {
    "_meta": { "io.modelcontextprotocol/subscriptionId": 4 },
    "uri": "file:///project/src/main.rs"
  }
}
```

Here the subscription ID is `4` and the changed file is `main.rs`. The specification's list-changed example uses the string `"listen-1"` as its subscription ID.